**Q: Writing my own "run shell command" tool would take me ten minutes. Why would I bother with Anthropic's `bash` tool if my app has to execute the command either way?**

The benefit is in how well Claude uses it. On the Claude API, `bash` is an Anthropic-schema tool: Anthropic publishes the schema and your application handles execution. These schemas are trained-in, meaning that Claude has been optimized on thousands of successful trajectories using those exact tool signatures.

As a result, Claude calls the tool more reliably and recovers from errors more gracefully than it would with a custom tool doing the same job. The published schema is the interface the model already expects. The same reasoning applies to the other tools in this group: `memory`, `text_editor`, `computer`, and `browser`.